When a new person is unable to sign in to Claude for Government, one possible cause is that nothing in the tenant tells the system which organization to place them in; a newcomer who matches no rule is shut out completely. The tenant administrator avoids this by covering the agency's users with at least one rule, and mapping the main email domain to the main organization is a sufficient beginning. These sign-in placement rules are called routing rules.